alphaXiv is a listing in the Claude marketplace, found at claude.com/marketplace/plugins/alphaxiv. Its one-line description reads "Fast search and full-text access over arXiv pre-prints." The listing therefore promises two things: a quick way to find arXiv pre-prints and a way to reach their full text. An "Add to Claude" link on the page lets a user add alphaXiv to Claude.